**Q: I'm new to this and staring at two different IDs for what looks like the same Slack channel. Which one does `id` mean in Anthropic's Terraform data source for Claude Tag channels?**

In `anthropic_beta_claude_tag_slack_channel`, part of the Anthropic Terraform provider (public beta), `id` is the channel's identifier and starts with `slch_`. Slack's own identifiers for the same channel are kept separately, in the read-only `slack` attribute.

The prefixes tell them apart. `slack.channel_id` starts with `C` or `G`, such as `C0456EFGH`, and `slack.workspace_id` starts with `T`, such as `T0123ABCD`. A value that starts with `slch_` belongs in the `id` argument. Slack's identifiers are the ones that the `find_one_by` argument takes.